The portfolio-rebalance-review skill in Anthropic's Claude for Financial Advisors plugin tells Claude not to recite the model lineup, which BlackRock Advisor Center returns in bulk. Claude instead offers a short shortlist that brackets the household's actual asset-class split and names what each model is for. When no model is assigned, the advisor picks. Claude never selects a model or risk profile, never falls back to stock risk-based sleeves, and leaves the mapping out until a pick is made. BlackRock-sourced model or fund suggestions are presented as options Advisor Center is offering, not as Claude's recommendation.